# A note to a new teammate: when adding a key is not the fix

Welcome aboard. You will soon meet this response from Anthropic's Compliance API, so here is how I read it:

```json
{
  "error": {
    "type": "not_found_error",
    "message": "Not found"
  }
}
```

The status is 404, and your first thought will be a mistyped route. Often the real meaning is that the request carried no credential the API accepts. Leave the key off, or send a Developer API key (`sk-ant-api03-...`), and even `GET /v1/compliance/activities`, which has no resource ID in it, answers this way. Only two endpoints treat such requests differently: organization settings and Security posture reply with 401 `authentication_error`.

Your second thought will be to attach a Compliance Access Key (`sk-ant-api01-...`) or a Console Admin API key (`sk-ant-admin01-...`). That is right for ordinary calls, but there are three situations where it is not the answer.

First, reading a flagged message. That read takes an access token for flagged messages in place of a key. Send the token; if the 404 persists, the cause is something else, because the token is not the only possible reason.

Second, deployments on Claude Platform on AWS or on Claude Models on Google Cloud (Anthropic managed). Compliance API requests there use the platform's credentials rather than a key, and switching to those credentials is the fix.

Third, the transparency log endpoints. Your key can be perfectly valid and still get `Not found`, because there may be no log that the key can read. Do not replace a working key on the strength of that response alone.